**Q: Our contracts team wants the official list of which Claude services Anthropic's BAA applies to. Where does that live?**

Send them to the Implementation Guide for HIPAA Entities on the Anthropic Trust Center. It holds the contractual list of Eligible Services, the term for the services covered under Anthropic's Business Associate Agreement (BAA).

Anthropic also publishes feature tables that show availability and BAA coverage for Claude Enterprise, Claude Code and Cowork, which help with checking a specific feature. When you need the contractual list itself, use the Implementation Guide. It also has the full list of eligible and non-eligible API features, which matters because not all API features are covered.